Release day for a fitness app is Thursday, and product counsel has received the launch plan together with ad copy calling the app "the most accurate tracker available." She needs to judge the release by her team's own sense of risk and decide what to do with that sentence.

The `product-legal` plugin in Anthropic's Claude for Legal has two agents that apply. Launch Reviewer reviews a product launch against the team's risk calibration:

```
/product-legal:launch-review
```

Marketing Claims Checker goes through the copy and flags what needs substantiation, what needs reframing, and what needs cutting:

```
/product-legal:marketing-claims-review
```

She reads the flags as input to her own decision. Outputs from Claude for Legal plugins are drafts for attorney review, and she remains responsible for the legal position taken.